`/math-proof:siege`, in the math-proof plugin for Claude Code, tests its bookkeeping script ledger.py before the Setup step by running it once with no arguments. The expected output is a line beginning "usage:". If Python runs but cannot open the script file, the skill treats the path as wrong, resolves it again through its fallback locations and runs it once more. When no ledger.py can be found, Claude tells the user to reinstall math-proof from `/plugin` and stops.